A block like the following, returned by Claude through the computer use toolset on the Claude API, only describes an action:

```json
{
  "type": "tool_use",
  "id": "toolu_01HqCF3nJ4Vzr8sTkPZ2wxYA",
  "name": "left_click",
  "toolset_name": "computer",
  "input": { "coordinate": [640, 60] }
}
```

A sandbox with a display, a desktop, installed applications and an agent loop is still incomplete until some code performs that click for real. The same holds for requests like "take screenshot" and "move mouse". The code that maps such abstract requests to real operations in the virtual environment is known as the tool implementations.